**Design note: transcript lifetime with a Claude Agent SDK session store**

*Context.* A `SessionStore` adapter receives a mirror of the session transcripts that the Claude Agent SDK writes locally. A transcript can exist in two places, on local disk and in the store, and each place has its own cleanup.

*The store.* The SDK never deletes from the store on its own. The adapter is responsible for retention, which it can provide through the backend's expiry or lifecycle mechanism or through scheduled cleanup, set according to whatever compliance requirements apply.

*Local disk.* Transcripts under `CLAUDE_CONFIG_DIR`, the config directory that the Claude Code subprocess uses, are swept by the `cleanupPeriodDays` setting. That sweep runs independently of the store.

*How the run started changes the picture.*

| Run type | Local transcript after the run | Retention that applies |
|---|---|---|
| Fresh session | Remains | `cleanupPeriodDays` locally, adapter policy in the store |
| Resumed from the store | None | Adapter policy only |

*Consequences for the design.*

1. Choose the store's expiry with resumed runs in mind. They leave no local transcript, so the store's retention is the only retention they have.
2. Monitor for `mirror_error` system messages, which have the shape `{ type: "system", subtype: "mirror_error" }`. They are how an application detects store data loss after the SDK drops a batch that it could not append.
3. Treat `mirror_error` on a store-resumed run as the severe case. Once that run ends, the dropped batch has no surviving copy.